A hydrologist's flood model has been rewritten, and the old and new outputs disagree in the last digits of some decimals because a different math library prints them. He considers hiding those fields from the comparison.

The equivalence comparison in the code-modernization plugin's `modernize-transform` command says a mask is the wrong tool here. Floating-point numbers that another compiler or math library prints slightly differently are handled by giving that case a `tolerance`. It takes `rel` or `abs`, plus a `why` stating the reason. The comparison script, `scripts/compare.py`, then compares numbers written with a decimal point or exponent within that tolerance, and compares every other byte exactly. The tolerance is listed in the result, so it is visible to anyone reading it. Masks remain reserved for fields that legitimately vary, such as timestamps and generated ids.